**Is a Claude response with no content free?**

An empty `content` field doesn't remove the charge when a structured outputs response fails to match its schema. The same is true when the JSON stops midway or never appears: the response is billed in each of these cases. On the Claude API, with models later than Claude 5.5, responses of this kind can be recognized by their stop reason, which reads `schema_enforcement_failed`.